Whatever an MCP server answers through a Claude Enterprise MCP tunnel is returned as the server sent it, with no edits by the tunnel's proxy. Two kinds of answer therefore lead away from the proxy when you troubleshoot. A redirect (301, 302, 307, or 308) is corrected in the connector URL, and a 421 is corrected in the server's own settings. Both show up in the proxy's log as the status on a `request completed` line.